**Q: Quick one: how is a self-hosted sandbox declared in Claude Managed Agents, and what lands on my team's plate afterward?**

The declaration is a config whose type is `self_hosted`:

```
config: {type: self_hosted}
```

A self-hosted sandbox also uses `ANTHROPIC_ENVIRONMENT_KEY`, so expect that name in your setup.

What lands on your plate is a defined share of the security work. The customer owns four areas: hardening, egress (outbound network traffic), key custody and trust boundaries. This is a real split of responsibility, because there are things Anthropic cannot do for a sandbox that you host. Assign an owner to each of those four areas when you plan the deployment, and don't count on Anthropic to fill the gaps.